Reaching the media server, answering heartbeats and recovering from a closed socket are three jobs on a Zoom RTMS signaling connection. The low-level RTMS connection example in the Zoom plugin, from Anthropic's knowledge-work-plugins repository, performs the first two in its `message` handler. On msg_type 2, the handshake response, it connects to `msg.media_server_url`. On msg_type 12, the keep-alive request, it replies with `{ msg_type: 13, timestamp: msg.timestamp }`. The third job is left to the app, marked by a comment in the `close` handler:

```javascript
signalingWs.on('close', (code, reason) => {
  console.log('Signaling closed:', code, reason);
  // Implement reconnection logic
});
```